**`worker_token_key` after the upgrade is done**

`worker_token_key`, a row in the `store_config` table, can still be deleted once self-hosted Claude Managed Agents is on the new release, which replaces the key that signs workers' tokens. Stop running work, make sure every server has stopped, delete the row, and start the new release again. On Docker Compose, stay in the running stack's directory for all of it and use:

```bash
echo "DELETE FROM store_config WHERE key = 'worker_token_key';" \
 | docker compose exec -T postgres sh -c 'psql -U "$POSTGRES_USER" -d "$POSTGRES_DB"'
```